**My agent pops up a permission dialog every time a skill points to one of its own scripts. How do I stop that?**

Allowlist your skill directories. When an agent that supports Agent Skills has a permission system gating file access, it should allow reads from skill directories so the model can open bundled resources without asking the user for confirmation.

What you're seeing is the expected result of skipping that step: each reference to a bundled script or reference file triggers a prompt. That breaks the flow for any skill that ships resources beyond its `SKILL.md` file.